**Will Claude's activity appear under my name in HubSpot's audit log?**

*I'm the admin who'll be making the private app for our Claude Tag connection. I figured that since I create it, the log would treat everything Claude does as coming from me. True?*

That isn't how it works. The private app you create in HubSpot for the Claude Tag HubSpot connector acts as its own identity in HubSpot's audit log. This matches how the connector authenticates: Claude connects with its own credential, the private app's token, and not with a person's. So the identity to look for in the audit log is the private app.